**Q: As far as I know, Claude only sees files I upload, so I'd have to drag in every PDF invoice and download the result each month. Right?**

Uploading or dragging in files is how it works on the web, but the Claude desktop app can go straight to a local folder. Setup has two steps: add the folder from the message box, then allow Claude to edit the files in it. With that permission, Claude reads what it needs and saves finished work back into the folder.

For your invoices, you could ask Claude to pull the numbers from the PDFs into one spreadsheet, then add each month's new invoices to that same file as a running record. A folder task like that can later run on a schedule.